**Handing finished work back to the session from a Go event loop**

A lookup tool has run inside your Go process, and the Claude Managed Agents session has yet to see its output. The permission check is already behind you: `evaluated_permission` was not `deny`, which forbids both running and answering, and any `ask` was confirmed before execution. The output travels as an event carrying the call's ID and the content, sent with the beta method `client.Beta.Sessions.Events.Send` in the `OfUserCustomToolResult` variant.

```go
result := &anthropic.BetaManagedAgentsUserCustomToolResultEventParams{
    CustomToolUseID: toolUseEventID, // ID of the agent.custom_tool_use event
    Content: []anthropic.BetaManagedAgentsUserCustomToolResultEventParamsContentUnion{{
        OfText: &anthropic.BetaManagedAgentsTextBlockParam{Text: output},
    }},
}
_, err = client.Beta.Sessions.Events.Send(ctx, session.ID, anthropic.BetaSessionEventSendParams{
    Events: []anthropic.BetaManagedAgentsEventParamsUnion{{OfUserCustomToolResult: result}},
})
```